**How do I get a diagram out of a Claude chat and into my slides?**

Hover over the inline visual, meaning the diagram, chart or tool that Claude drew inside its answer, and a few options appear in the corner. "Copy as image" gives you a snapshot for notes or slides, and it's the right choice most of the time, including for your deck. If you want the source code instead, pick "Download as SVG" or "Download as HTML." Inline visuals are offered on all plans while in beta, on claude.ai on the web and in the desktop apps, and not yet on mobile.